A developer working from a train has a connection that keeps dropping. She wants Claude Code to keep trying failed API requests longer, so she sets a large retry count and wonders why requests still give up well before fifty tries:

```bash
export CLAUDE_CODE_MAX_RETRIES=50
```

Claude Code's `CLAUDE_CODE_MAX_RETRIES` environment variable defaults to 10 retries and is capped at 15, so her 50 goes past the cap and the most she can get this way is 15.

The cap doesn't apply when `CLAUDE_CODE_RETRY_WATCHDOG` is set. With that variable in place, the default number of retries is higher and there is no cap. Whichever limit is in effect, Claude Code retries internally and, if telemetry is enabled, reports one `claude_code.api_error` OpenTelemetry event only after it gives up on the request.